Microsoft Entra writes the `aud` claim differently depending on token version. In v1.0 tokens it holds the identifier URI that was passed as `resource`, such as `api://<APP_ID>`, while in v2.0 tokens it holds the audience app registration's client ID, the `<APP_ID>` GUID. To keep tokens meant for other applications from being exchanged for Claude API access through Workload Identity Federation, copy the decoded `aud` value exactly into the federation rule's `audience`. This excerpt fits the v1.0 example:

```json
"match": {
  "audience": "api://<APP_ID>"
}
```